Billions of dollars in real corporate spend, across 50,000+ businesses, is how a Claude marketplace listing describes the basis of the data that its plugin opens up to Claude users. The stated purpose is to let those users search and analyze Ramp spend. The plugin is called Ramp Data, and the piece that gives Claude users access to the data is the Ramp Data MCP.